A chief risk officer is weighing a proposal to let AI agents write the morning risk notes. She has two questions for the team. Who has the last word on what gets approved? And if someone asks weeks later why a note said what it did, can the firm show what the explanation rested on?

Anthropic's guide "The AI investment firm" states an outcome for agents in middle-office risk management that answers both. According to the guide, risk managers review the drafted commentary before they sign off, so the agent supplies a draft and the sign-off stays with people. The guide also says that risk managers can trace each explanation to the data as it stood that morning. For her second question, this means an explanation is tied to that morning's state of the data.